Built-in tools should keep working after you give an agent an extra tool of your own. A self-hosted sandbox worker in Claude Managed Agents (beta) responds just to the tools it has registered, so in the Python SDK you hand `EnvironmentWorker` one list that holds both kinds. The factory takes `env`, expands the built-in toolset with `*`, and appends your custom tool function, `get_order_status` here:

```python
await EnvironmentWorker(
    client,
    environment_id=environment_id,
    environment_key=environment_key,
    workdir="/workspace",
    tools=lambda env: [*beta_agent_toolset_20260401(env), get_order_status],
).run()
```

The built-in portion comes from `beta_agent_toolset_20260401`.